**`joinMeetingWithRetry` in the Zoom plugin's Linux bot example**

`joinMeetingWithRetry` is the `MeetingBot` method that brings the bot into a meeting in the Zoom plugin's Linux Meeting SDK example. It takes four arguments: the meeting number, the meeting password, the OBF token (which lets the bot join on behalf of a user) and a display name. The program returns exit code 1 when the join fails, and also earlier if the meeting info or OBF token fetched from the REST API is empty.

```cpp
MeetingBot bot(config);
bool joined = bot.joinMeetingWithRetry(
    meetingInfo.number,
    meetingInfo.password,
    obfToken,
    "Transcription Bot"
);

if (!joined) {
    cerr << "ABORT: Failed to join meeting" << endl;
    return 1;
}
```